A caterer wants a weekly look at how his business is growing, but he has linked almost none of his tools to Claude and wonders whether he has enough to begin.

The marketing-monday skill in Anthropic's Small Business plugin has a low bar. Any one of three connectors, which are the links that let Claude read from a tool, is enough to run it: PayPal, Shopify, or HubSpot. Six others each add a layer: Apollo, Clay, Mailchimp, Square, Stripe, and TikTok Ads. With none of them connected, the skill still works. He can supply CSV exports and paste in his reviews, and those become the inputs. The competitor scan is web-native, so it runs with no connector at all whatever he has linked.